# Worked Example: Reading the `usage` Object of a Claude Messages API Response

A developer has sent a request to the Claude Messages API (`POST /v1/messages`) and wants to know what the call consumed and how it was served. The answers are in `usage`. These are the values from the sample 200 response for `claude-opus-5-5`:

```json
"usage": {
  "cache_creation": {
    "ephemeral_1h_input_tokens": 0,
    "ephemeral_5m_input_tokens": 0
  },
  "cache_creation_input_tokens": 2051,
  "cache_read_input_tokens": 2051,
  "inference_geo": "global",
  "input_tokens": 2095,
  "output_tokens": 503,
  "output_tokens_details": {
    "thinking_tokens": 0
  },
  "server_tool_use": {
    "web_fetch_requests": 2,
    "web_search_requests": 0
  },
  "service_tier": "standard",
  "speed": "standard"
}
```

**Step 1: the flat token counts.** Four numbers are direct children of `usage`. Here `input_tokens` is 2095, `output_tokens` is 503, and both `cache_creation_input_tokens` and `cache_read_input_tokens` are 2051.

**Step 2: the nested token counts.** Two objects hold further figures. `cache_creation` contains `ephemeral_1h_input_tokens` and `ephemeral_5m_input_tokens`, each 0 in the sample. `output_tokens_details` contains `thinking_tokens`, also 0.

**Step 3: server tool activity.** The `server_tool_use` object counts requests instead of tokens. It shows two web fetches (`web_fetch_requests`) and no web searches (`web_search_requests`). Server tools affect how step 1 should be read: `max_tokens` limits each call to the requested model, and a request that uses server tools can call the model more than once, so `usage.output_tokens` can end up larger than `max_tokens`.

**Step 4: the string fields.** Three entries are not counts at all. The sample gives `inference_geo` as `"global"`, `service_tier` as `"standard"` and `speed` as `"standard"`.